Copy the apply command out of the Claude Console dialog and store it with the whole Terraform folder when setting up Google Cloud customer-owned storage for Enterprise Frontier Safeguards (beta). A passing test, or activation of the bucket through the Admin API, ends the Console's display of that command. It carries your project ID, project number, organization ID, bucket name and region, and it follows an initialization step. With sample values, the pair is:

```bash
terraform init
terraform apply -var "project_id=acme-claude-storage" -var "project_number=123456789012" -var "organization_id=8a3f2c1e-5b7d-4e9a-a1c6-2f4e8d0b7c35" -var "bucket_name=acme-claude-retention" -var "region=us-east5"
```